Between runs, a stage-lighting company's cue-sheet agent forgets each venue's quirks, so the developer copies a notes folder in and out of the agent's machine by hand. The agent has to keep running on the company's own hardware.

Memory stores in self-hosted sandboxes replace the copying. They belong to the Managed Agents API on the Claude API. List a store in `resources` when creating the session, and your worker downloads it into the sandbox and syncs the agent's changes back. The worker must be `ant` CLI 1.33.0 or later, or `EnvironmentWorker` from the Python, TypeScript or Go SDK, on a POSIX filesystem, since Windows hosts aren't supported.

The capability is in beta on every model, so no model choice changes its status. It requires this beta header:

```
managed-agents-2026-04-01
```